**Code review: a pre-check that a Claude Tag Bundle is editable**

This Python snippet uses the Claude Tag API, which is in beta and limited to Claude Enterprise organizations. It reads a Bundle target, the record of one Bundle attached to one Slack channel or workspace.

```python
client = anthropic.Anthropic()

target = client.beta.organization.claude_tag.bundles.targets.retrieve(
    "btgt_011CZkZpBv9yQd6wKhAr8MnU1CZkZwPd5fSj8tMxUr3ZcH",
    bundle_id="capp_011CZkZjLP1cWxj5EtMmdgbq",
)

print(target.type)
# Target found, so the Bundle is safe to update
```

**Comment 1: the conclusion doesn't follow.** The call is valid, but it describes one attachment. The same Bundle might also be attached to a project or to an Enterprise Grid as a whole, and both are unsupported. Switching to a list of all targets wouldn't close the gap, because most unsupported attachments have no Bundle target.

**Comment 2: handle the error on the write.** For a Bundle with an unsupported attachment, a content change returns `400` with `bundle_attachment_not_supported`. The one exception is deleting credentials, which the API permits. The script should catch this code and report that the edit belongs in claude.ai.

**Comment 3: don't exclude too much.** The pull request description proposes skipping Bundles that a channel rule applies to channels by name. That filter isn't needed, since a channel rule doesn't block API changes. Attachments to channels, group direct messages, workspaces, and Slack defaults (Claude Tag's **Slack** page in claude.ai) are supported as well.

**Comment 4: name the right people in the failure message.** Organization owners and Claude Tag admins create, edit, and delete Bundles in claude.ai. Channel managers and on-call members can make only limited changes, and only to some Bundles. Channel rules do matter for deletion in claude.ai: a Bundle that a channel rule applies can be deleted by an organization owner alone.